Code that detects subagent calls by a single tool name can miss them when the Claude Agent SDK version changes. Releases before Claude Code v2.1.63 labeled the subagent tool `"Task"` in `tool_use` blocks, and current ones label it `"Agent"` there. The `system:init` tools list still shows `"Task"`. The remedy is to test `block.name` against both strings, written in Python as:

```python
block.name in ("Task", "Agent")
```